**Does a Claude Code plugin need every kind of part?**

An author who has only a hook to distribute doesn't have to add a skill, and an author with one skill doesn't have to add an agent or an MCP server. Claude Code accepts whatever mix the author chooses and makes none of these kinds mandatory. Skills, agents, hooks, and MCP servers are all examples of what Claude Code calls a plugin's components.